**Claude 3 Sonnet for high-throughput tasks**

Claude 3 Sonnet was described as the model with the optimal balance between intelligence and speed for high-throughput tasks in the evaluation set of the Claude Cookbook guide "Retrieval augmented generation" (July 2, 2024). Sales forecasting and targeted marketing were the examples given. The evaluation set was written for older models, so the description applies to the models of that time.